**We make a medical device, not a drug. I believe the trial protocol skill in Anthropic's life sciences marketplace covers devices too. Is that correct?**

Yes, it covers both. The Clinical Trial Protocol skill in the Life Sciences Marketplace for Claude Code (GitHub repository anthropics/life-sciences) is described as a way to "Generate FDA/NIH-compliant clinical trial protocols for medical devices or drugs." Its plugin ID is `clinical-trial-protocol@life-sciences`. To use it, add the marketplace and then install the skill:

```bash
/plugin marketplace add anthropics/life-sciences
/plugin install clinical-trial-protocol@life-sciences
```

It is a different plugin from Clinical Trial Forecast, the skill in the same marketplace that estimates a registered trial's probability of meeting its goal.